A two-person studio building a bird-identification app wants its review agent to work in a hosted container with restricted network access that still permits package managers, and to keep notes from one run to the next.

Two short YAML files cover both needs with `ant apply` (CLI 1.30.0 or later), the command that creates Claude API resources from files. The environment, `environments/cloud.yaml`, declares a cloud container with limited networking:

```yaml
name: review-env
description: Cloud container with limited networking for review sessions.
config:
  type: cloud
  networking:
    type: limited
    allow_package_managers: true
```

The memory store, `memory_stores/review-notes.yaml`, can consist of just a name and a description:

```yaml
name: Review notes
description: Recurring issues and house-style decisions the reviewer has recorded between runs.
```

Running `ant apply .` from the repository root creates both and records their IDs in `claude-lock.json`.